Contract edits go back to a counterparty as tracked changes in a Word file, so the redline is best produced in that file. After the review findings are agreed, a lawyer can open the other side's draft and request the changes from Claude for Word. With tracked changes mode on, each change appears as a revision, and Word's own review pane is where it gets accepted or rejected.